# Dependency table: if you edit one SPIRE value, what else affects Claude API access?

In SPIRE-based Workload Identity Federation, a workload trades a JWT-SVID (a signed token carrying its SPIFFE ID) for Claude API access. Several settings only work in agreement with a value kept somewhere else. The table covers SPIRE Server's `server.conf` and the `helper.conf` of spiffe-helper, the utility that writes the token to a file.

| Setting | Example | Must agree with |
|---|---|---|
| `jwt_issuer` | `"https://oidc-discovery.prod.example.com"` | The OIDC Discovery Provider's public URL and the issuer URL registered with Anthropic, because this value becomes the `iss` claim that Anthropic matches |
| `default_jwt_svid_ttl`, or an override on a registration entry | `"5m"` | The federation issuer's maximum token lifetime (1 hour by default), which it may equal but not exceed |
| `agent_address` | `"/run/spire/sockets/agent.sock"` | The location of the SPIRE Agent socket |
| `jwt_audience` | `"https://api.anthropic.com"` | The federation rule's `audience` matcher; this value is always the same |
| `cert_dir` and `jwt_svid_file_name` | `"/var/run/secrets/anthropic.com"` and `"token"` | `ANTHROPIC_IDENTITY_TOKEN_FILE` on the application container, here `/var/run/secrets/anthropic.com/token`, since the file is written under `cert_dir` |

Anthropic's token-exchange endpoint enforces the lifetime row by rejecting over-long tokens, and it does so for every SPIFFE implementation.

Two settings look like dependencies but are not. The first is the hostname in `trust_domain = "prod.example.com"`, which need not match the issuer's hostname: the trust domain scopes `sub`, and the issuer URL is where Anthropic fetches signing keys. The second is `daemon_mode = true`, which can be left out of `helper.conf` because spiffe-helper already defaults to daemon mode.